**Choosing among tool search, context editing and programmatic tool calling**

Tool search, context editing (in beta) and programmatic tool calling all reduce the size of an AI agent's requests to Claude, but they target different content: tool definitions, tool results Claude no longer needs, and tool results Claude never needed to read, in that order. The way to choose is to start with the feature that matches where the agent's tokens go. The other two can be added afterward if they also fit the agent. A codebase agent with 70 tools that uses only 2 or 3 per question, for example, matches tool search.